**Match guards on `CallError::Api` in Rust**

`CallError::Api(error)` matches every Claude API error response in the Anthropic Rust SDK, and match guards narrow it. `error_code()` selects one error code (`ErrorCode` is in `anthropic::error`), `kind()` selects one status such as 429, `is_client_error()` selects every 4xx, and `is_server_error()` selects every 5xx. The first arm that matches wins, so narrower patterns go first.

```rust
// err is a CallError
match err {
    CallError::Api(error)
        if error.error_code() == Some(&ErrorCode::EnforcedSpendLimitReached) => { /* one code */ }
    CallError::Api(error) if error.kind() == ApiErrorKind::RateLimit => { /* 429 */ }
    CallError::Api(error) if error.is_client_error() => { /* other 4xx */ }
    CallError::Api(error) if error.is_server_error() => { /* 5xx */ }
    _ => {}
}
```